**How the Compliance API logs a new run of the Claude Meetings assistant**

The Claude Meetings assistant acts for a member of an organization by joining a meeting as its own participant and writing notes into a Claude project. Each time it is started, the run receives a tagged ID that looks like "mtas_01HX...", which Anthropic's Compliance API stores in `meeting_assistant_id`. Anyone listing activities through `GET /v1/compliance/activities` finds the start under the type `meeting_assistant_started`.